**Test plan: an event handler that records advisor consultations**

*Component under test.* A client for Claude Managed Agents (beta) reads session events and logs each time the primary thread consults its advisor, the model enabled through the `advisor` member of the `multiagent` block. Every consultation runs as a thread that the platform spawns under the name `anthropic.advisor` and that terminates itself when finished.

*Case 1: typical order.* Feed these events in sequence and expect one logged consultation with its advice attached:

1. `session.thread_created`
2. `session.thread_status_running`
3. `agent.thread_message_received`
4. `session.thread_status_idle` with `stop_reason: end_turn`
5. `session.thread_status_terminated`

*Case 2: late delivery.* Move the `agent.thread_message_received` event after the idle and terminated events. The platform does not guarantee that advice arrives before them, so the handler must still attach it. A handler that reads "terminated" as "advice already delivered" fails this case.

*Case 3: name fields.* On lifecycle events, put `anthropic.advisor` in `agent_name`. On the delivery, put it in `from_agent_name`. The handler must check the right field for each kind of event.

*Case 4: absent events.* Include no `agent.tool_use` and no `agent.thread_message_sent` for the consultation, because the platform emits neither. The handler must detect the consultation without them.

*Case 5: an ordinary subagent report.* Send an `agent.thread_message_received` whose `from_agent_name` is a roster agent's name and expect no advisor entry in the log.

*Not needed.* A fixture in which a roster agent shares the advisor's name. An enabled advisor reserves `anthropic.advisor`, and listing an agent with that literal name returns a 400.